# Five mistaken beliefs about paused Managed Agents sessions

A Claude Managed Agents session (beta) can stop for a spending limit or for a tool call that needs the client. Each belief below leads to a wrong recovery step.

**"Some event will nudge a session past its budget."** None will. When `session.status_idle` reports a `stop_reason.type` of `budget_reached`, the remedies are to set the budget above the consumed list cost or to remove it. Either change makes the paused work resume automatically.

**"Raising the budget restarts all workflow runs."** It restarts the ones that the budget paused, and the session marks each with a `workflow_run.status_running` event. A run that an interrupt paused remains paused.

**"A call that shows `ask` has not been approved yet."** The `evaluated_permission` value on a tool call event stays `ask` after you approve the call. A client that reconnects to a paused session should look through the session's events for its own `user.tool_confirmation` before it sends another.

**"Each call found after reconnecting needs my answer."** Two kinds should be skipped. The first is a call whose session thread has terminated. The second is a call whose thread already shows an `agent.tool_result` or `user.custom_tool_result` for it that you didn't send.

**"A subagent's blocking calls stay out of the primary thread."** In a multiagent session, the server cross-posts them. A subagent's custom tool calls and its calls that need confirmation under a permission policy appear on the primary thread too.